An "Other" choice is an extra entry that a Claude Agent SDK app can display after the options Claude supplies in an `AskUserQuestion` call, the tool for clarifying questions. It accepts text input, which covers cases where none of Claude's predefined options match what the user wants. The answer value sent back is the text the user typed, never the word "Other". If the user chooses "Other" and enters a custom format, the `answers` object reads:

```json
{ "How should I format the output?": "Bullet points only" }
```